Halfway through a run, an equity analyst opens the working files of an earnings preview and finds revenue and gross profit but no margins and no growth rates. He wonders whether something failed.

Nothing is missing. Phase 5 (Financial Data Collection) of the `earnings-preview-single` skill, in the S&P Global plugin in Anthropic's anthropics/financial-services repository, tells Claude: "Do NOT calculate margins or growth rates yet." In this phase Claude writes raw data only, to files such as `/tmp/earnings-preview/financials.csv`.

The calculations are deferred to Phase 6, Verification & Calculations. There Claude reads all intermediate files back with `cat` and computes metrics such as gross margin % (gross_profit / revenue) and operating margin % (operating_income / revenue). The skill's stated reason is data integrity: Phase 6 works from files rather than compressed conversation context.